**Q: I know Opus 4 and Sonnet 4 got deprecated in the Go SDK, so I moved to Opus 4.1 thinking it was unaffected. Is it?**

Claude Opus 4.1 was marked as deprecated too, in a later release. The Anthropic Go SDK (anthropic-sdk-go) did this in two steps. Version 1.36.0, released 2026-04-14, marked Claude Sonnet 4 and Claude Opus 4 as deprecated. Version 1.47.0, released 2026-06-05, then marked Claude Opus 4.1 as deprecated. If your project is pinned between 1.36.0 and 1.46.0, your copy of the SDK has the first two deprecations and predates the third, which may be why Opus 4.1 looked unaffected.